**Our ERP account is our plant's account, so can't Claude for Manufacturing just treat everything in it as ours?**

It doesn't, and the plugin's ERP-scope reference for the `onboarding` skill gives the reason: an ERP account is rarely one plant's alone. It tends to be shared with other businesses, customised field by field, or both. The reference's authors describe one NetSuite account they saw that held 515 items, only 10 of which were the plant's parts. The remainder were coffee and retail. That is why Claude for Manufacturing, from Anthropic's claude-plugins-official repository, has onboarding establish which part of the account is this plant and record it, so skills don't have to assume it.